**Questions about Chat and Chat + Claude Code seats on Claude Enterprise**

*How can an admin tell whether the organization has these seats?*
Open **Organization settings > Members**. Some existing usage-based Enterprise organizations, meaning those billed for actual consumption, show two seat types there: **Chat** and **Chat + Claude Code**.

*Does anything change in the middle of the contract?*
No. Both seat types and their pricing hold until the next contract renewal.

*Can the organization renew on the same two seat types?*
It cannot. This billing model ends for the organization at its next renewal.

*What replaces it?*
The plan transitions automatically to the single Enterprise seat model. Every user, whichever seat they held before, moves to the all-inclusive Enterprise seat, which is priced per user per month.

*Do people on Chat seats gain Claude Code?*
Yes. The Enterprise seat includes Claude Code access, and all users are moved onto it.

*Does "all-inclusive" mean that usage is covered?*
The fee for the Enterprise seat pays for access only, and usage is billed separately at standard API rates. How that usage is paid depends on the purchase route. Self-serve plans, bought online, use credits purchased upfront, while sales-assisted plans, bought through Anthropic's Sales team, are billed monthly in arrears.

*Are Standard and Premium seats the same thing?*
Those names belong to older seat-based Enterprise plans with per-seat usage limits, which are a separate case from Chat and Chat + Claude Code seats.